# Life cycle of a Message Batch

A Message Batch comes into existence when a client sends Messages requests to Claude Platform's Message Batches API. From there, the system processes the batch asynchronously and treats every request in it independently of the others. The client polls the batch's status in the meantime, and retrieves the results once processing has ended for all of the requests.